Before the agent in a wedding-florist ordering system submits a wholesale purchase, the shop owner has to approve it. The agent pauses at that step, and the developer is unsure whether her TypeScript client should regard the pause as the end of the job.

It should not. In Claude Managed Agents, a `session.status_idle` event whose `stop_reason.type` is `requires_action` means the agent is waiting on a client-side event. That may be a `user.tool_confirmation` for a call marked `evaluated_permission === 'ask'`, or a `user.custom_tool_result` for a tool the client runs. Send what is owed and stay in the loop:

```ts
if (event.type === 'session.status_idle' &&
    event.stop_reason.type === 'requires_action') continue
```

One exception applies to self-hosted sandboxes. If the session idles this way with no tool call pending, the worker failed its claimed work item, and continuing to wait is wrong: surface the failure, fix the host and send `user.interrupt`.